Length rules in the client-side compaction instruction for Claude Fable 5.1, the prompt for applications that summarize long Claude API conversations themselves, start from one sentence about its six required items:

```text
Be complete on these even at the cost of length; keep everything else concise.
```

The instruction then treats the speakers differently. What the user said, asked for, shared, or established stays close to the user's own words. The model's explanations and reasoning can shrink to what they concluded or produced, as long as nothing in the six items is dropped.